An employee whose account sits in an Enterprise Admin Console organization and also in a Claude organization without the console may find that Claude Desktop starts in the second one. The app then asks whether to move, with two choices. Declining with **Not now** stops the question on that device, though the move stays available later in the account menu. The choice that moves the user into the admin console organization is labeled **Switch and restart**.